# Worked example: three runs of a cached Node.js status line in Claude Code

Claude Code runs a status line script repeatedly, sends it session JSON on stdin, and shows what it prints. This Node.js script, with the parsed input in `data`, sets up its cache as follows:

```javascript
const sessionId = data.session_id;
const CACHE_FILE = path.join(os.tmpdir(), `statusline-git-cache-${sessionId}`);
const CACHE_MAX_AGE = 5; // seconds

const cacheIsStale = () => {
    if (!fs.existsSync(CACHE_FILE)) return true;
    return (Date.now() / 1000) - fs.statSync(CACHE_FILE).mtimeMs / 1000 > CACHE_MAX_AGE;
};
```

Suppose `model.display_name` is `Opus` and `workspace.current_dir` is `/home/user/project`, a repository on branch `main`.

**First run.** No cache file exists, so `cacheIsStale()` returns true. The script confirms the repository with `git rev-parse --git-dir` and reads the branch with `git branch --show-current`. It counts two lines from `git diff --cached --numstat` (staged files) and one line from `git diff --numstat` (modified files), writes `main|2|1`, and prints:

```text
[Opus] 📁 project | 🌿 main +2 ~1
```

The directory shown is the base name of `workspace.current_dir`.

**Second run, 3 seconds later.** The file is younger than the 5-second limit. No git command runs, and the script prints the same line from the cached values.

**Third run, 7 seconds after the first.** The file's age is now greater than `CACHE_MAX_AGE`, so all four git commands run again and the file is rewritten with current counts.

Had the cache held no branch, as happens outside a git repository, the output would stop at the directory:

```text
[Opus] 📁 project
```